**Turning off an application setting in Claude for Government**

The **Claude Desktop**, **Claude Code**, and **Claude for Microsoft 365** settings on the Claude for Government **Config** page each control one application. Turning one off stops the members that the setting applies to from using that application. The tenant's choice limits its organizations: when the tenant has turned a product off, an organization cannot turn it on. If the tenant has **Claude Code** off, for example, an organization owner cannot enable the command-line tool.